**Before and after: a unit-conversion script for bakers, with and without a budget (Python SDK)**

A bakery script was written for Claude Haiku 4.5 with extended thinking, the deprecated Messages API mode that takes a fixed token budget.

```python
import anthropic

client = anthropic.Anthropic()

response = client.messages.create(
    model="claude-haiku-4-5",
    max_tokens=16000,
    thinking={"type": "enabled", "budget_tokens": 10000},
    messages=[{"role": "user", "content": "Scale a 700 g dough at 68% hydration to 5 kg."}],
)

for block in response.content:
    match block.type:
        case "thinking":
            print(block.thinking)
        case "text":
            print(block.text)
```

**When the "before" form is valid.** That `thinking` value works on `claude-haiku-4-5-20251001`, `claude-opus-4-5-20251101` and `claude-mythos-preview`, and in deprecated status on `claude-opus-4-6` and `claude-sonnet-4-6`. Extended thinking is offered on the Claude API, Amazon Bedrock, Amazon Bedrock (bedrock-runtime), Claude Platform on AWS, Claude Models on Google Cloud (Anthropic managed and Google managed) and Microsoft Foundry. The model list varies by platform: Amazon Bedrock, for instance, offers it only on Claude Haiku 4.5, and Claude Mythos Preview is listed only for the Claude API.

**When to leave it.** Being valid is not a reason to keep it. The budget belongs only where the model rejects adaptive thinking, or in older code awaiting migration. If the target model accepts both modes, adaptive thinking is the one to choose, with effort governing depth and cost.

**The "after" form.** On a model that accepts adaptive thinking, remove `budget_tokens` and change the type:

```python
thinking={"type": "adaptive"}
```

The third step is to pick an effort level. The switch changes some behavior, which the extended thinking migration guide describes, so compare the script's outputs before and after.